Twelve repositories need the same plugin review, but the platform lead has credentials ready for only three of them. She wonders whether adding the workflow to the other nine will break their builds.

With the `scan-plugins` GitHub Action from anthropics/claude-plugins-community, missing credentials are handled gracefully. The action authenticates to Anthropic in one of two ways: a static key, or Workload Identity Federation inputs such as `anthropic-federation-rule-id`, which exchange the job's GitHub OIDC token for a short-lived access token. She should set one or the other, not both.

```yaml
        with:
          anthropic-api-key: ${{ secrets.ANTHROPIC_API_KEY }}
```

If neither `anthropic-api-key` nor `anthropic-federation-rule-id` is set, the scan is skipped as a graceful no-op. She can therefore add the workflow everywhere and roll out auth incrementally. The action's static pin check, which needs no auth, still runs in the repositories without credentials.